**Xero and QuickBooks compared: year-end mode in tax-season-organizer**

Year-end mode in tax-season-organizer, a skill in Anthropic's small-business plugin, gathers contractor payments for 1099s. Its Connector Query Guide treats Xero and QuickBooks as peers under the plugin's `shared/connector-neutrality.md` file, so Claude is told to work with whichever ledger is connected. The two routes differ in how the candidate list is built.

| | Xero | QuickBooks |
|---|---|---|
| First pull | `get_1099_report_summary` | All bill payments and checks to vendors, January 1 to December 31 |
| How candidates are found | For a US organisation, Xero already computes payees, yearly totals and tax-ID status in one call | A filter on vendor type or category |
| W-9 signal | Tax number field on the contact record; empty means no W-9 on file | EIN/SSN in the vendor profile indicates a W-9 on file |
| Captured per payee | Name, tax ID present or not, total paid, payment dates | Name (legal name if available), EIN/SSN, total payments, payment dates and amounts, vendor type or 1099 eligibility flag |

On the Xero route, the summary becomes the candidate list and Claude skips directly to the W-9 check. The QuickBooks filter keeps vendors typed "1099 eligible" as well as vendors categorized as consulting, contract labor, subcontractor, freelance, design, legal, accounting, marketing or staffing.

QuickBooks data can also arrive as an uploaded vendor CSV, from which the skill maps payee name, amount, date, payment method and EIN/SSN status. After that mapping, the aggregation and threshold logic is identical wherever the data came from. The live connector is tried before any CSV, so the fallback drops out with no change to the skill if the QuickBooks MCP connector later exposes vendor payment records directly.